The product manager for a furniture-assembly assistant sees that one variant jumped in score and asks what exactly was edited. Until now the developer has answered such questions by pasting diffs into chat.

The full report viewer for eval hill-climbing, the loop of changing a Claude-powered app and re-running a fixed eval, already shows this. The developer sends a pointer to `report.html#tab=summary`. The Summary tab lists the variants in a sortable table, and clicking a variant row opens the diff drawer, which renders that round's `vN/change.patch`, the saved record of what changed. Because the patch is cut against real source paths, the manager sees edits to the app's own files. The drawer belongs to the full viewer; the lite report shows only the primary metric.